Diego manages a small product team and wants a research agent on his workstation that holds multi-turn conversations and does not lose them when the container goes down. The Tier 1 Local Docker guide in Anthropic's claude-cookbooks repository calls this hybrid mode: the agent runs behind a server, and its sessions are kept on the host.

He starts it from the Docker folder of the hosting directory:

```bash
cd claude_agent_sdk/hosting/docker/
docker compose up --build
```

This command starts the FastAPI server and mounts the host folder `./sessions` at `/data` inside the container. The mount matters because `/data` is the default value of `CLAUDE_CONFIG_DIR`, the location that the image says to mount for persistence. With it in place, conversations survive container restarts. Diego then sends his requests from another shell.